Figures appear on the floor view of Anthropic's claude-for-manufacturing plugin only for machine rows marked `confirmed`; rows marked `proposed` or `unmapped` draw none. Those three values belong to the `Status` column of the floor layout table. A label whose reading was `unsure` rather than `clear` can never reach `confirmed`, and that mark is held in the row's `Read` column. The day the person said yes is recorded for confirmed rows, with `-` for the rest, in the column `Confirmed at`.